**Q: What goes in the header of a well-documented Claude Code slash command?**

The complete command template in `documentation-patterns.md`, a reference file of the plugin-dev plugin's command-development skill, begins with YAML frontmatter, the block of settings between two `---` lines at the top of the Markdown file. It has four fields:

```markdown
---
description: Clear, actionable description under 60 chars
argument-hint: [arg1] [arg2] [optional-arg]
allowed-tools: Read, Bash(git:*)
model: sonnet
---
```

The `description` should be clear, actionable and shorter than 60 characters. The other three fields appear with sample values: `argument-hint` lists two arguments and an optional one, `allowed-tools` names `Read` and `Bash(git:*)`, and `model` is set to `sonnet`.